The Console agent builder and the session viewer are two visual aids for Claude Managed Agents, both found in the Claude Console. In the Console agent builder, you create agents, configure them and test them through a visual interface. The session viewer looks at sessions: combined with per-session usage totals, it lets you see what an agent did and what it used.